**`platform_telemetry_destination_updated`**

`platform_telemetry_destination_updated` appears in the Claude Compliance API feed (`GET /v1/compliance/activities`) when a telemetry destination's configuration is updated. It includes state changes and changes to the workspace scope, whether the type or the list set through an update's `workspace_ids`. Workspaces that the update took off or put on the list are also recorded as workspace_removed and workspace_added activities. Previous and current values are kept for only four settings: the endpoint URL, the traces URL, the content mode and the workspaces type.